Because humans occasionally act outside the bounds of their role, companies accept sometimes onerous data retention and monitor things they would rather not monitor. Philip Martin, Uber's CISO (Chief Information Security Officer), argued in an October 13, 2026 Anthropic interview that frontier models bring the same risk: they may be directed to act outside the constraints expected of them. His conclusion was that safe and secure rollout of AI systems will require the equivalent of what every company already runs for its people, an insider threat program for models.